**What do I import to get `backend`?**

*I copied `MyBrowser(backend, url_policy=url_policy)` from Anthropic's browser driver example and can't find `backend` anywhere in the SDK. Which package has it? And is that URL policy the recommended one?*

No package provides it. In the `MyBrowser` example for the browser toolset (beta, in the Python and TypeScript SDKs), `backend` is a stand-in for a wrapper you write around a browser automation library such as Playwright. The driver stores it and delegates to it:

```python
class MyBrowser(BetaAbstractBrowserToolset20260801):
    def __init__(self, backend, **options):
        super().__init__(**options)
        self.backend = backend
```

Calls like `self.backend.goto(input.url, input.tab_id)` and `self.backend.tabs()` therefore refer to methods on your own wrapper. The URL policy, a check the SDK runs for `navigate`, is likewise only an example. If you'd rather not build this layer, start from a provider's driver.